Whether Claude Models on Google Cloud is Google managed or Anthropic managed, a refused request can be retried on another model from within the Claude SDK. That retry is also offered on Microsoft Foundry, on Claude Platform on AWS, on Amazon Bedrock and its bedrock-runtime variant, and on the Claude API directly. The feature behind it is client-side fallback, and every one of these platforms has it in beta.